**Q: If I ask the S&P Global Plugin for a short write-up on a company, what kind of file do I get back, and where do the numbers come from?**

That request goes to the plugin's Tearsheets skill. It generates a company tearsheet, meaning a formatted document of one to two pages, and delivers it as a Word document. The contents are populated with live data from S&P Capital IQ. According to the README in the anthropics/financial-services repository, the skill requires an S&P Global LLM-ready API subscription. The README's example prompt is "Generate a business development tearsheet for Palantir." Outputs are not guaranteed to be correct, so the README says to verify them.